An account owner is the person to tell when a tracked champion turns up at one of their customers or at an account where an opportunity is open. In either case, the champion is not put into a sequence unless the owner is involved. Claude is directed to handle these moves this way by the Common Room plugin's watchlist skill, published in anthropics/knowledge-work-plugins.